**Why a tab may be missing from the terminal Inspector**

An absent tab in the MCP Inspector TUI has two main explanations. One is transport: Auth covers HTTP or SSE servers, Network covers SSE and Streamable HTTP, and Console covers stdio, so each is hidden for other transports. The other is server support. Without resource subscriptions there is no Subscriptions tab, without the skills extension no Skills tab, without Tasks no Tasks tab, and without the Events extension (plus a modern-era connection) no Events tab.